A request to upgrade just one subdirectory of Claude API code from Python SDK 0.x to 1.x reaches further than that subdirectory. As soon as any code under the project root is included, the root files that declare or lock the `anthropic` dependency come along with it. On the manifest side, these are `pyproject.toml`, `requirements*.txt`, `setup.py`/`setup.cfg` and `Pipfile`. The lockfiles are `uv.lock` and `poetry.lock`.